When an engineer using the Griffin31 plugin types a greeting to Griffin or Griffin31, such as "hey Griffin", "hello" or "hi", Claude is told to turn to one particular skill before it replies. Starting work on a tenant is the other trigger. The aim is to open the Griffin31 account and reach the fixing stage quickly, and the skill that handles this is named get-started.